**Q: I'm budgeting for a feature that uses Claude's web search tool. My understanding is that I only pay for tokens on the Messages API, so the searches are effectively free, right?**

They aren't free. Each search that the web search tool makes is billed on top of what you pay for tokens. Your estimate therefore needs two parts, the token cost and the cost of the searches, and one request can include several searches.

Dynamic filtering helps with the token part. On Claude 4.6 and later models, `web_search_20260209` and later tool versions filter search results by default, so only relevant content reaches the context window and search-heavy requests use fewer tokens. The searches themselves are still billed.